A payer reviewing prior authorization (PA) requests can automate that review with the skill called prior-auth. A question that spans a corpus of contract documents gets an answer with verified citations from the skill called contracts. A clinical trial protocol for a medical device or a drug is generated by clinical-trial-protocol. All three belong to Claude for Healthcare, the plugin in the anthropics/healthcare repository.